Multi-step tasks in Claude Cowork use more of a person's usage than quick questions do. In Cowork, the user describes an outcome and Claude works through the steps to reach it, such as reading files, using connectors, and creating documents. Because such tasks draw more usage, limits can be reached quickly. This applies to the legacy Cowork setup, where the message box shows **Chat** and **Cowork** separately, and **Settings > Usage** shows current usage.